How often does a pub-quiz generator repeat itself? A developer building one on Claude wants to know how many questions recur across her whole set of test topics. No single result row can hold that figure, so she has been writing remarks like "the newer prompt repeats less" in her notes.

When hill-climbing on an eval with `/claude-api hillclimb`, such a figure counts as an aggregate metric: one computed across cases instead of per row. Inter-rep consistency, the agreement between repeated runs of a case, is another example. Aggregates that inform a recommendation still have to be on record, and their home is `metrics.md`, as a comparison table with an entry for each variant. The full report viewer renders that table. A prose remark is not a substitute, because it describes the comparison without letting a reader verify it.